A logistics company is planning a dispatch agent that has to reach outside services, and its infrastructure lead asks two things before approving the design: where can this run, and is it a finished feature or an early one?

The feature in question is the MCP connector, which links Model Context Protocol (MCP) servers, the providers of external tools and data, to agents. It is part of Claude Managed Agents, which is in beta. The beta header is `managed-agents-2026-04-01`.

Four platforms offer it, each in beta: the Claude API, Amazon Bedrock, Claude Platform on AWS, and Claude Models on Google Cloud (Anthropic managed). If the company picks Amazon Bedrock, setup changes: AgentCore Gateways replace server URLs, and the default permission policy is different there.